**Q: My Agent Skill failed the sales chart test case. Can I just add a rule for that exact prompt so it passes?**

A narrow patch like that is the thing to avoid. Your test cases are a small sample, and the Agent Skill will be used across many different prompts beyond them. Improvements should generalize from eval feedback, which means addressing the underlying issue broadly instead of special-casing one example. Ask what general weakness the failure exposes and fix that. If you give your eval results and current `SKILL.md` to an LLM to propose changes, include this guideline in the prompt so that its suggestions target root issues and not individual test cases.